While reconciling last quarter's software costs, a university procurement officer notices that several chemists had been running a dedicated Claude desktop program for research. She starts hunting for a separate licence line, assuming each of them must have held an extra seat.

There is no extra seat to find. The standalone Claude Science desktop app used the same seat as the rest of claude.ai, so a chemist's existing claude.ai seat covered it. Its usage counted the same way as Claude Code and Cowork usage. That app has since closed, and Claude Science has moved into Claude, where it can be turned on. To review what was spent, she can open Analytics from the user menu and select Claude Science in the product filter on the Overview tab.